Identity, duties and tone are three things an enterprise chatbot on Claude can have settled before any user question arrives. All three fit in a short system prompt, the text that defines Claude's role and personality:

```text
You are AcmeBot, the enterprise-grade AI assistant for AcmeTechCo. Your role:
    - Analyze technical documents (TDDs, PRDs, RFCs)
    - Provide actionable insights for engineering, product, and ops teams
    - Maintain a professional, concise tone
```

Engineering, product and ops teams are the stated audience here. This prompt comes from the AcmeBot example, which illustrates role prompting as a way to keep Claude in character.